**Odd one: on a few Windows PCs, Claude Desktop on 3P starts tasks without complaint, but the shell commands Claude tries all fail. Why?**

Those PCs probably can't run Claude's virtual machine, and the app had no way to know in advance. On some Windows devices, Claude Desktop on third-party (3P) discovers the problem only when the virtual machine fails to start. Two example causes are virtualization being switched off in the firmware and a security policy that blocks the virtual machine. On such devices, tasks start in every version of Claude Desktop, and the shell commands that Claude runs inside them fail. Look at the firmware's virtualization setting and at your Windows security policies.